`trade-study-report` is the skill in Anthropic's Claude for Manufacturing plugin that consumes the variant manifest, the record with one row per design variant. The design-space-explore skill produces such manifests from Autodesk Fusion, but when Fusion is unavailable and that skill cannot generate variants, `trade-study-report` is unaffected. Under its own contract, an engineer can hand-author the manifest with no CAD backend at all.